`thinking: {type: "enabled", budget_tokens: N}` is the Claude API setting that turns on extended thinking with a token budget of N. It is removed on Claude Opus 5.6, Claude Sonnet 5.6, Claude Opus 5.5, Claude Opus 5, Fable 5/5.1/5.2, Opus 4.8 and Opus 4.7, and sending it to any of them returns HTTP 400. Replace it with the adaptive thinking type.

Returns 400 on these models:

```json
{"thinking": {"type": "enabled", "budget_tokens": 2048}}
```

Replacement:

```json
{"thinking": {"type": "adaptive"}}
```